**Q: I'm building a small broker that swaps the session token from our Claude Code self-hosted environment for internal credentials. Some of our engineers are admins. Should their sessions inherit those rights?**

They shouldn't. When your service exchanges `CLAUDE_CODE_SESSION_ACCESS_TOKEN` for internal credentials, scope them to what a single coding session should reach. Grant read and write access to the resources the session needs for coding tasks, and leave out administrative capabilities the creator holds elsewhere.

The reason is where the token lives: it's an environment variable inside the session, readable by any code Claude runs and by any tool or MCP server the session starts. Any of those could present it to your broker. Self-hosted environments are in public beta for Team and Enterprise plans.